Someone who wants Claude to write new Cypress tests, revise existing ones or repair broken ones can find that capability in the Claude marketplace on claude.com. The same plugin covers recorded results, since it links Claude to Cypress Cloud for viewing test results and managing a test suite with the data. It is listed under the plain name Cypress.